"Can we ship yet, or do we keep testing?" asks the founder of a plant-care chatbot built on the Claude API. Several model and effort combinations remain unrun, and nobody has defined a finish line.

An eval-driven cost search has one. The incumbent is the cell (a model tier plus an effort level) that passed the quality floor and set the cost to beat, c*. The walk ends when two conditions hold together. First, no unprobed cell projects under c*. Second, the extension trigger is quiet; it fires only when the top tier in the grid failed at low effort and its passing cells price near the tier held above the grid.

Once both are true, the incumbent is the answer. Unrun cells that project above c* do not need to be tested.